**Capping how long the server keeps working**

An operations engineer named Ravi schedules Claude jobs in half-hour slots. Some heavy requests outlast their slot, and he wants the server itself to give up sooner.

The `server_timeout_minutes` parameter of the beta Messages API sets how many minutes the server works on a request. It takes an integer from 15 to 60, and the default is 60, which is longer than Ravi's slots.

```json
{"server_timeout_minutes": 25}
```

He can't ask for less than 15 minutes or more than 60. The value is an upper bound and is not precise, so his scheduler shouldn't expect the request to end at an exact second. With `resumption` left at its disabled default, a request that is still running at the timeout ends in a `timeout_error`.